After shipping a new tool on her company's remote server, Ngozi finds that Claude Code shows the server as `cached` with yesterday's tool count. She selects **Reconnect** in `/mcp`, assuming it wipes the saved list.

On a `cached` server it doesn't: **Reconnect** connects the server now and keeps the entry. That entry lives in Claude Code's discovery cache (v2.1.221 or later), which stores the tool list of a remote HTTP or SSE MCP (Model Context Protocol) server from a previous session.

These actions in a server's `/mcp` menu discard its entry:

* **Disable**
* **Clear authentication**
* **Reconnect**, when the server is connected or failed

Once the entry is gone, the next connection fetches the tool list from the server instead of from the cache. Since Ngozi's first **Reconnect** connected the server, a second **Reconnect** on it discards the entry.